**I added a new tool to my agent and now every call to the Claude API fails with 400, even "hello". I thought a broken tool would only matter when Claude tried to use it?**

A broken tool definition matters as soon as you send it. An invalid schema in a tool definition is one of the Claude API's parameter-validation errors, so the API rejects the request itself with 400 `invalid_request_error`, whatever the user's message says. Inspect the schema of the tool you just added, correct it, and send the request again, since retrying the same payload won't succeed. On Claude Opus 5.6 and Claude Sonnet 5.6, a strict-tool schema containing a keyword that isn't part of JSON Schema, such as `nullable`, is also a 400.